**Q: We have some old access groups in our organization that I'd like to clean up from a Rust script. How do I list them and delete one?**

With the Anthropic Rust SDK, use the beta resource for RBAC (role-based access control) groups, `client.beta().organization().rbac_groups()`. Its `list(RbacGroupListParams)` method calls `GET /v1/organizations/rbac_groups` and, when awaited, returns `Page<BetaRbacGroup>`. Its `delete(RbacGroupDeleteParams)` method calls `DELETE /v1/organizations/rbac_groups/{rbac_group_id}` and returns `BetaDeletedRbacGroup`, a separate type from `BetaRbacGroup`.

```rust
// list_params: RbacGroupListParams
client.beta().organization().rbac_groups().list(list_params).await
```

```rust
// delete_params: RbacGroupDeleteParams
client.beta().organization().rbac_groups().delete(delete_params).await
```